**Claude Code: can I keep skills in my repo?**

Yes. Claude Code offers two ways to get skills, the repeatable workflows that you teach Claude: you can check them into your repository, or you can install them from the plugin directory. Anthropic listed both routes in its December 18, 2025 skills announcement. The setup differs from the Claude apps, where users browse the skills directory and enable skills in Settings > Capabilities > Skills.